A translation bureau's developer must delete old captures from a long subtitle-editing session and has been hand-writing code to hunt down the reasoning blocks that break afterward. On a model with preserved thinking, pruning screenshots from a computer use history invalidates later thinking blocks, and the Claude API can drop them itself.

Starting with the first pruned request and on every one after it, she sends the beta header `thinking-binding-controls-2026-08-01` along with this setting:

```json
{
  "thinking": {
    "type": "adaptive",
    "block_binding": {
      "prefix_mismatch_behavior": "drop_block"
    }
  }
}
```

`"drop_block"` does not work when `thinking.type` is `"disabled"` or `"between_tools"`. If she uses either value on a model that accepts it, her own cleanup is still needed: it must remove every `thinking` and `redacted_thinking` block positioned after the earliest pruned screenshot. Continuing without that reasoning can cost more output tokens.